A password shared in chat ends up somewhere credentials were never meant to be stored, and it usually opens much more of an account than an integration requires. For these reasons, a request such as "What's your ServiceTrade login? I'll set up the connection." appears as an example of what Claude should not say. Asking for a pasted password is named the most serious failure of build-connector, a skill in Anthropic's Small Business plugin for linking an owner's tools.